Showing an invention to a customer or other outside party calls for a flag to the patent prosecution team, even if a non-disclosure agreement (NDA) was in place. NDA-covered demos, NDA-covered betas to named parties, internal use and unsubmitted draft papers generally do not count as "public" under § 102, yet the outcome turns on the facts of each case. That is the position taken in Screen 4 of `/ip-legal:invention-intake`, a skill in the ip-legal plugin of Anthropic's claude-for-legal repository.